**How to remove leftover tmux panes from a Claude Code agent team**

Claude Code's experimental agent teams run in-process by default, and that mode works in any terminal. Split-pane mode, in which teammates have their own panes, requires tmux or iTerm2. With tmux, teammates can still be running after the session of the lead (the session that coordinates the team) has ended. The cleanup depends on where you started the lead.

If you started the lead inside tmux, close the teammate panes in your own tmux window.

If you started the lead outside tmux, the panes are in a session named `claude-swarm` on a separate tmux server, reached through tmux's `-L` flag. End that session from your shell in three steps.

1. List tmux's sockets and look for a name made of `claude-swarm-` followed by the lead's process ID:

```bash
ls "${TMUX_TMPDIR:-/tmp}/tmux-$(id -u)/"
```

2. Confirm that the lead has exited, replacing `<lead-pid>` with the process ID from the socket name:

```bash
ps -p <lead-pid>
```

Continue only if the output is a header line alone. A listed process means you should skip this socket, so that you don't end a team that is still running.

3. End the session with the same `<lead-pid>` value:

```bash
tmux -L claude-swarm-<lead-pid> kill-session -t claude-swarm
```

The message `no server running` means that the session has already ended.